**Storing Claude's memory in a local folder without writing a handler**

When a directory on disk such as `./memory` is enough to hold what Claude remembers between conversations, Python and TypeScript developers can skip writing their own memory tool handler. Both SDKs include one already, called `BetaLocalFilesystemMemoryTool`. The Python example hands it to `client.beta.messages.tool_runner`, a beta-namespace helper that runs the loop of tool requests and results, and `until_done()` returns the final message.

```python
import anthropic
from anthropic.tools import BetaLocalFilesystemMemoryTool

client = anthropic.Anthropic()
memory = BetaLocalFilesystemMemoryTool(base_path="./memory")

runner = client.beta.messages.tool_runner(
    model="claude-opus-5-6",
    max_tokens=1024,
    messages=[{"role": "user", "content": "Remember that the launch review is on Friday."}],
    tools=[memory],
)

final_message = runner.until_done()
```